An MCP App is an interactive UI that an MCP server adds to Claude, and a view is one rendered instance of that UI in Claude. Once the app renders in Claude, its view can send Claude a message when the user does something in the app that needs Claude's help. In a shopping list app, for instance, a button can ask Claude to plan dinners from the items on the list. The view sends the message with `app.sendMessage`, and Claude acts on it only with the user's agreement.